**The /keyword-cluster command**

`/keyword-cluster` is a slash command in the SearchFit SEO plugin for Claude Code, a free toolkit for search engine optimization. Its input is a list of keywords separated by commas. As the plugin's marketplace listing describes it, the command does two things with that list: it groups the keywords by intent, and it maps them to content types.

```
/keyword-cluster
```